A content editor at a tea company cannot proofread every translated page, and she would rather not keep adding style rules by hand. Reversia's roadmap, as described in Anthropic's case study of the Shopify translation platform, planned two further uses of Claude aimed at those problems. The first was automatic quality scoring: Claude would evaluate its own translations before publication and flag segments that fall below a confidence threshold, so merchants review only what needs attention. The second was persistent brand memory, which would let the system learn each merchant's preferences over time and make translations progressively more on-brand without additional glossary configuration. The glossary is Reversia's system of merchant-defined translation rules. Both features were plans at the time of the case study, not functions already released.